An Anthropic investigation involving preserved content needs to proceed without depending on the customer's key. For that reason, when a Claude Platform organization has a customer-managed encryption key (CMEK), content kept past the standard retention window gets re-encrypted outside that key. Only the preserved items move; other retained content stays under the customer's key. The organization's evidence that this happened is the Access Transparency event named `cmek_preserve`, found on its Compliance API Activity Feed.